An IT coordinator at a nonprofit has read the short marketplace description of the tool that brings Anthropic's courses into Claude, and a colleague now asks her where to read more before they both add it.

The Claude Academy connector points to one address for further information: academy.claude.com/help/mcp. That page sits on Claude Academy itself, Anthropic's free learning site at academy.claude.com. The connector lets people search, read, and work through Claude Academy courses and tutorials from within Claude, using the read-only tools `search_academy`, `get_content`, `list_content`, and `show_content`. For anything beyond the marketplace summary, she can send her colleague to academy.claude.com/help/mcp.